# Image blocks in the Claude Messages API

A request to the Claude Messages API (`POST /v1/messages`) carries pictures as image content blocks inside a message's `content` array. Such a block has `type: "image"` and a `source` that says where the picture comes from. Three kinds of source exist. A base64 source embeds the bytes in `data` and labels them with a `media_type`, which must be `image/jpeg`, `image/png`, `image/gif` or `image/webp`. A URL source has `type: "url"` and a `url`. A file source has `type: "file"` and a `file_id`.

Before the model observes an image, the server may transform it. The optional `transformations` object on the block configures this step. Every key in the object names a condition that the server transforms images for, and the value picks the transformation to apply. A key that is left out keeps its default behavior, and sending `{}` has the same effect as leaving the field out entirely.

The `oversized_image` key covers an image that exceeds the model's maximum image size. Its default is `"downsize"`: the server scales the image down until it fits. The model then observes different dimensions from the ones you sent, and you are not told. The alternative is `"error"`, under which the server rejects the request with a 400 error that names the image's dimensions and the largest dimensions that fit. You can then scale the image deliberately, and it is never silently scaled down.

```json
{
  "type": "image",
  "source": {
    "type": "base64",
    "media_type": "image/png",
    "data": "<base64-encoded bytes>"
  },
  "transformations": {"oversized_image": "error"}
}
```